**Messages refused because the billing account needs credits in Claude for Government**

Users on a self-managed tier in Claude for Government have all of their messages refused while the billing account behind their organization is in need of credits. The refusals continue until credits arrive, and Anthropic alone is able to supply them. An organization owner can confirm this cause at **Settings > Readiness**, where the check called **Add credits** appears as unfinished.